# Four mistaken beliefs about tools and credentials in Claude Managed Agents

Claude Managed Agents connects agents to MCP (Model Context Protocol) servers using credentials kept in a vault, a store that Anthropic manages on your behalf. Each belief below sounds plausible and is wrong.

**"My Notion integration token will work for Notion's MCP server."** A token with the `ntn_` prefix authenticates against Notion's REST API. Placed in a vault as the credential for `mcp.notion.com`, it will not work, because the MCP server and the REST API use different auth systems.

**"If no credential matches the server, nothing connects."** A connection is still tried. When none of the vault's MCP credentials matches the URL of a declared server, Managed Agents attempts the connection unauthenticated.

**"My application has to renew OAuth tokens before they expire."** For credentials of type `mcp_oauth`, renewal is handled for you. The platform refreshes them automatically with the standard OAuth 2.0 `refresh_token` grant.

**"Tool output is offloaded at 100,000 tokens, and only for MCP tools."** This one contains two errors. Very long tool results are moved to a file in the sandbox, and the agent receives a truncated preview and the file path. The limit that triggers this counts characters: it is 100,000 characters, or roughly 25,000 tokens. It also covers the built-in agent tools, such as `bash` and `grep`, in the same way as MCP tools.